The system prompt, file resources, and skills are the three routes for injecting context in Claude Managed Agents (beta). Context is one of the things you continue to control after migrating from a Messages API loop, even though the session now stores conversation history on the server. Of the three, the system prompt is set on the agent definition.